**Two stock problems that sales history shows early**

Money spent on inventory can go wrong in two ways: the item customers came for runs out, or a pallet of something nobody wants sits unsold. According to one Anthropic skill, both can be read in sales records well ahead of the trouble, and stock should be regarded as cash the owner has already paid out. Owners reach it with questions like "am I going to run out" or "what is not moving," or with a request such as "draft a PO for my supplier." That skill is inventory-planner in Anthropic's Small Business plugin.